Each saved report records when it was created, when it last ran, how often it runs, its full spec and its history of changes. Dates are written as YYYY-MM-DD, and the cadence takes one of four values:

```
Created:   <YYYY-MM-DD>
Last run:  <YYYY-MM-DD>
Cadence:   <one-off | weekly | monthly | quarterly>
```

The report name sits above these lines as a `###` heading. Below them come the spec, formatted as in `report_spec.md`, and a `Revisions:` list of dated lines saying what changed and why. This is the entry format of `saved_reports.md` in the report-builder skill of Anthropic's small-business plugin.